**Promotions and content edits on families (commerce-agents merchant agent)**

A promotion in Anthropic's commerce-agents merchant agent may name a family (a product with options) or a single variant. On a family id it expands to one line per variant, each showing its own before and after, and every line counts toward the items-per-change limit. A content edit may also name either. On a family id it edits the shared content, and a backend whose variants share the family's content fields refuses those fields on a variant, which is what the retail example does.